Lucía writes the reusable prompt templates that her team's MCP server offers. She wants to fetch one filled in with a price of `1.50` and needs the trailing zero to survive. In the MCP Inspector CLI, `--method prompts/get` fetches a prompt by `--prompt-name`, and `--prompt-args` supplies its arguments as `key=value`. Prompt arguments are always strings, so the CLI sends each value verbatim. `price=1.50` goes out as `"1.50"`, and `q=` goes out as the empty string `""`.

```bash
mcp-inspector --cli node build/index.js --method prompts/get \
  --prompt-name my_prompt --prompt-args price=1.50
```

This differs from `--tool-arg` on `tools/call`, which shares the `key=value` form but lets the tool's input schema decide how each value is typed.